Binder Gauntlet, Anthropic's skill for designing and checking de novo miniprotein binders in the anthropics/life-sciences repository, sets a rule in its developability reference for how Claude handles computed results. The instruction reads: "Report values; compare to reference proteins or controls; do not invent pass/fail cut-offs." A computed property of a design is therefore presented as a number beside the same number for a comparator protein.